A `pause_turn` response from the Claude API, returned when the server-side tool loop reaches its iteration limit, belongs in `messages` as a new assistant message with its content untouched. After appending it, send the request again, and the server resumes where it left off.

```python
messages.append({"role": "assistant", "content": response.content})
response = client.messages.create(
    model="claude-opus-5-6", max_tokens=16000, messages=messages, tools=tools
)
```

In a manual loop, also pass the last `container.id` as `container` once a response has included one.